**Hooks and MCP servers in `claude plugin details`**

`claude plugin details` lists a Claude Code plugin's hooks and MCP servers in the component inventory but gives them neither a cost estimate nor a row in the per-component table. Hooks are harness-only and have no model context cost. MCP tool schemas are resolved at runtime and are not counted.

```text
Hooks (1)  PostToolUse  (harness-only — no model context cost)
MCP servers (1)  formatter-tools  (tool schemas resolved at runtime; not counted)
```

For the MCP portion, run `/context` in a session where the plugin is enabled and look at the `MCP tools` category.